# Design note: how Claude Code treats file encodings, and when that changed

Claude Code checks encoding in two places: when a tool modifies a file, and when Claude publishes a file as an artifact.

## Editing tools

Edit, Write and NotebookEdit produce UTF-8 output, or UTF-16LE preceded by its byte-order mark. Converting a file from one encoding to another is something they never do on their own. Validation applies to the file's bytes as a whole, which means a file intended as UTF-8 that has one bad byte sequence anywhere in it gets `File is not valid UTF-8`.

## Artifact publishing

For a publish, Claude Code decodes the file as UTF-8 by default. It switches to UTF-16 when the file opens with a little-endian UTF-16 byte-order mark. If a file with that mark fails to decode, the error names `UTF-16`, but the instruction it gives is unchanged: rewrite the file as UTF-8.

## Earlier behavior

| Versions | What Claude Code did |
| :- | :- |
| Before v2.1.267 | It uploaded an artifact file that wasn't valid UTF-8 text or contained the replacement character `U+FFFD` without checking, and the server refused the publish. |
| Before v2.1.296 | Edit and NotebookEdit applied edits to files that weren't valid UTF-8 and saved every byte they couldn't decode as `U+FFFD`. |
| Before v2.1.299 | Write could replace a file that wasn't valid UTF-8 and save it as UTF-8. |

The first row changed where a refusal happens: the publish failed in both cases, and newer versions stop it before the upload. The other two rows describe versions that altered such files. Anyone on a version affected by those two rows should update Claude Code.